**`auto` with untrusted end users in Claude Managed Agents**

`auto` has the server evaluate each Claude Managed Agents tool call, and it reads text in a `user.message` event or a `user.define_outcome` description as the developer's intent. Untrusted end-user input relayed there is read the same way and can get a call allowed. Any tool you would not let that end user run without review should use `always_ask`, which holds calls until you send a `user.tool_confirmation` event. A `configs` entry for `bash`:

```json
{ "name": "bash", "permission_policy": { "type": "always_ask" } }
```